# Decision Guide: Failed or Blocked Chat in the Zoom Video SDK for Web

The chat example in the partner-built Zoom plugin of anthropics/knowledge-work-plugins sorts chat failures by switching on `error.type`. Here `chatClient` is the ChatClient, the SDK object that handles chat for a session.

```javascript
try {
  await chatClient.sendToAll('Hello');
} catch (error) {
  switch (error.type) {
    case 'IMPROPER_MEETING_STATE':
      // Not in a session
      break;
    case 'INSUFFICIENT_PRIVILEGES':
      // Chat disabled or no permission
      break;
    case 'INVALID_PARAMETERS':
      // Invalid message or receiver
      break;
  }
}
```

**Is the type `IMPROPER_MEETING_STATE`?** The user is not in a session. A related ordering rule is that `client.getChatClient()` only works after `join()`.

**Is the type `INSUFFICIENT_PRIVILEGES`?** Either chat is disabled or the user lacks permission. A host is able to turn chat off or restrict it to public messages, which is why an app should check privileges. The plugin's React `Chat` component reflects them in its interface. Under `ChatPrivilege.NoOne` it disables the input, the Send button and the receiver dropdown, and it displays "Chat has been disabled by the host". Under `ChatPrivilege.EveryonePublicly`, the public-only setting, it disables the dropdown used to pick a receiver.

**Is the type `INVALID_PARAMETERS`?** The message or the receiver passed to the call is invalid, so those are the values to inspect.

**Is the app about to send a file?** File transfer has its own check, which belongs before the send. `chatClient.isFileTransferEnabled()` reports whether the feature is enabled.

```javascript
const isEnabled = chatClient.isFileTransferEnabled();
```